`toolResults` is the argument that decides whether a TypeScript take-over works on the Claude API tool runner (beta). A take-over denies tool calls from the loop: you inspect the yielded `message`, then hand `runner.pushMessages` the assistant turn plus a user turn of results. The functions are stopped when `toolResults` holds a `tool_result` for every call. With the assistant turn pushed alone, the tools run anyway.

```typescript
runner.pushMessages(
  { role: "assistant", content: message.content },
  { role: "user", content: toolResults }
);
```